Someone running a reporting job on the legacy Claude Haiku 4.5 is tired of replies that open with an introductory sentence. She wants the answer to begin directly with the data.

The Claude Cookbook recipe "Prompting Claude for 'JSON mode'" (March 3, 2024) handles this with prefill: the request ends with a partial assistant message that includes an opening brace, and Claude carries on from there. In the Python SDK:

```python
messages=[
    {
        "role": "user",
        "content": "Give me a JSON dict with names of famous athletes & their sports.",
    },
    {"role": "assistant", "content": "Here is the JSON requested:\n{"},
],
```

This works only with `claude-haiku-4-5`. Claude Opus 5.5, Claude Sonnet 5.5, Claude Fable 5.1 and Claude Haiku 5.5 return a 400 for it. Prefill also removes the chance for Claude to reason step by step ("Chain of Thought") before writing the JSON.